**Questions and answers about the Ravio MCP**

**Who can use the Ravio MCP?**
A user needs an Admin, HR, Market Analyst, or Recruiter role on a paid Ravio plan. Both parts of the condition apply, so the role and the paid plan are needed together.

**What does it connect Claude to?**
Ravio's listing in the Claude marketplace says that the MCP securely links Claude to Ravio's compensation benchmark data, together with the user's own pay and salary bands.

**Where do the benchmarks come from?**
By Ravio's account, they are built from live employee records that sync directly from the HR systems of companies themselves. Ravio calls the benchmarks trusted, names People and Reward teams as the audience, and says that every insight has a transparent methodology behind it.

**Are there tools for explaining results?**
Four tools in the Ravio MCP start with `explain_`. Two concern targets: `explain_band_market_target` and `explain_employee_target`. The other two are `explain_benchmark_differential` and `explain_category_gender_pay_gap`.

**Which tools handle equal value categories?**
The Ravio MCP has two tools with "equal value" in their names. One is `create_equal_value_categories` and the other is `add_role_to_equal_value_category`.

**What do the `check_` tools cover?**
There are two, and both carry the string `euptd`. Their names are `check_euptd_first_time_setup` and `check_euptd_readiness`, the first naming first-time setup and the second naming readiness.